A business with no payroll system connected, neither Gusto nor QuickBooks Payroll, ends up with a validated run sheet to enter by hand. A business on Gusto whose blockers (issues Gusto reports as standing in the way of payroll) stop the staging gets the same sheet along with those blockers explained in plain English. Claude reports the blocked result as an outcome rather than a failure, following payroll-prep, a skill in Anthropic's small-business plugin.